An agent's `effort` level lives inside its `model` object in Claude Managed Agents, so it is lost when a session overrides `model` through `agent_with_overrides`, the object that changes an agent for a single session. The override replaces the `model` object in full. Without its own `effort`, the session runs at the default effort level of the overriding model. To run at a specific level, set `effort` inside the override's `model` object. The level has to be one that the model supports, because an unsupported level returns a 400 error.